**Q: I review container configs for my team. What hardening does the reference Docker Compose file for Claude Platform MCP tunnels actually apply?**

In the reference file for MCP tunnels (research preview), the tunnel stack's images are pinned by SHA-256 digest, as in `cloudflare/cloudflared@sha256:0e56c13c7058fcef9c4f0e7d83372f82330548dbf8f8b366f3d8b506526d93b2`. Each of the stack's services (`setup`, `cloudflared` and `mcp-proxy`) also carries these settings:

```yaml
user: "65532:65532"
read_only: true
security_opt:
  - no-new-privileges:true
cap_drop:
  - ALL
```

In order, those run the container as a non-root user, make its filesystem read-only, disable privilege escalation, and drop every Linux capability. The file is a reference, and adapting it to your organization's security requirements is left to you.